"One person made many attestation changes" is a sample Security posture detection rule that alerts when a user changes attestations faster than is usual for your organization. It works on Compliance API Activity Feed activities stored in a security information and event management (SIEM) system.

```sql
type == "org_security_control_attestation_updated"
AND actor.type == "user_actor"
| group by organization_uuid, actor.user_id over a sliding 1 hour of created_at
| where count(distinct id) >= 10
```

Treat 10 and 1 hour as examples only, and pick both numbers from your own activity.